Employees at a logistics company start filing help-desk tickets with the same complaint. Whether they mention Claude in a Slack channel or send it a direct message, the reply says that Claude Tag has been turned off for their organization. The company is on an Enterprise plan.

On Enterprise, Claude Tag (Claude working in Slack) depends on one switch, `Enable Claude Tag`, at the top of the Claude Tag admin page. The earlier admin page labels it `Enable Claude Tag for your organization`. While the switch is off, every mention and every direct message gets that reply. Launching Claude Tag turns the switch on, and an Owner can also turn it on. The help desk should ask an Owner to open the admin page, under Organization settings › Products, and switch it on.